**Design note: changing an agent's capabilities mid-conversation**

Our agent calls the Claude API on Claude Mythos 5.1, a model with preserved thinking. The API checks each replayed `thinking` block against the system prompt, tools and earlier messages recorded in its `signature`. Anything that changes during a session therefore has to arrive as an addition, leaving what was already sent intact. Three features are affected.

**Plan and read-only modes.** The first draft replaced the tool list and the system prompt whenever the user switched modes. Both replacements are edits. The revised design withdraws tools with `tool_removal`, offers them again with `tool_addition`, and delivers the mode's instructions as an appended message.

**The dispatcher tool.** Some of our actions sit behind a single generic tool, with the callable names written in the system prompt. The `tools` array never changes in that arrangement, which hides the problem: adding or removing an action rewrites the system prompt. We will freeze the prompt and announce each change in an appended message, worded along the lines of "You can now call X".

**Per-turn reminders.** The harness used to attach a status line to the latest user turn and strip it on the next request. A message that was sent with extra content and comes back without it has been edited, which invalidates the thinking blocks after it. Reminders and token counts handled this way have the same effect, whether they are removed or rebuilt with new values.

**Open check.** The `tools` array itself must not be regenerated from live state such as plugins, permissions, connected MCP servers or a feature flag. Descriptions and schemas need the same review for dynamic content.